To shorten a Claude Messages API conversation that holds running or late async tool results, first check `messages` for a `compaction` block produced by compaction on demand. If one is there, the token-threshold method is refused, and the `compaction` parameter becomes usable only after the async calls are converted to ordinary calls. If none is there, leave the `compaction` parameter out and use the `context_management` edit called compaction at a token threshold.